**My JSON parser chokes on some `tool_use` inputs from the Compliance API local session messages endpoint, mostly the long ones. Is the data corrupt?**

Check the block's `truncated` flag, because those inputs were probably cut by the size cap. This Claude Enterprise endpoint limits tool strings through `tool_use_input_max_bytes` and `tool_result_max_bytes`, 10,000 bytes each by default. An oversized string is cut on a character boundary, its block gets `"truncated": true`, and a suffix is appended inside the string, such as:

```text
…[truncated; pass tool_result_max_bytes=-1 for the server max]
```

Since `input` is a JSON-encoded string, a truncated one is no longer valid JSON. Parse only blocks where `truncated` is `false`, or raise the cap and refetch; `tool_use_input_max_bytes=-1` requests the server maximum of about 1 MiB.